**Q: Input usage keeps growing across the requests of one long turn, even though my prompt is a single sentence. Where is it coming from?**

It comes from Claude's own earlier output. With Resumable Messages, the Claude API beta (`resumption-2026-10-08`) that lets one assistant turn span several requests, each resuming request counts the turn's earlier output as input. The second request counts what the first one produced, and the third counts what the first two produced, so a short prompt doesn't keep the later requests small.

This affects the cost of the whole turn. The API also bills each request that it serves, including retries. Since a turn can pause many times, set a budget for the turn and stop resuming when you reach your own limit.